A freelance media buyer has inherited a furniture retailer's ad account. Sales from the campaigns are weak, and he cannot tell whether the tracking is wrong, the ads are failing to reach people, the videos are poor, or viewers simply do not buy.

The `tiktok-ads-account-audit` skill addresses this question. It is one of 11 read-only agent skills in TikTok Ads Optimizer - Automations.app, a plugin listed in the Claude marketplace. The listing says the skill audits TikTok campaign performance and isolates bottlenecks of four kinds: measurement, delivery, creative or conversion.

Those four categories line up with the buyer's four suspicions, so the audit is aimed at narrowing down where the problem sits. He can get the skill by choosing "Add to Claude" on the plugin's marketplace page.